**Q: How does Substack use Decagon?**

Substack, a self-publishing platform, is one of the Decagon customers named in Anthropic's case study on Decagon, a customer support platform whose AI agents run on Claude. Substack uses those agents to support writers in three ways: assisting with platform-specific questions, troubleshooting publishing issues, and explaining monetization options. The case study offers Substack as an example of Decagon customers deploying AI agents that adhere to their policies and practices and represent their brand voice in each interaction.